Before writing any code, the developer of a theatre's lighting-cue agent lists two parts to build: something that picks up waiting jobs after a notification, and something that carries each one out on the theatre's machine.

The Claude Managed Agents SDKs supply both for self-hosted environments, where Anthropic runs the agent loop and your infrastructure executes the tools. The two helpers live under `client.beta.environments.work`:

- `poller(...)` yields claimed work items. With `drain=True` it stops when the queue is empty.
- `worker(workdir="/workspace")` in Python, or `worker({workdir})` in TypeScript, returns the worker. Its `handle_item` (Python) or `handleItem` (TypeScript) services one already-claimed item without polling.

A webhook-triggered drain joins them: iterate over the poller and hand every item, including its `secret`, to the worker's handler. Run this as a background task after acknowledging the `session.status_run_started` delivery, because a session run lasts longer than the delivery timeout.